**Custom, Anthropic-schema, and server tools: who does what**

Your own tools, Anthropic-schema client tools, and server tools are the three categories of tool on Claude Platform. They differ in who writes the schema and where the code executes.

| Category | Schema | Execution |
| :-- | :-- | :-- |
| Your own tools | You write it | Your application runs each call |
| Anthropic-schema client tools | Anthropic publishes it | Your application runs each call |
| Server tools | Provided by Anthropic | Anthropic's infrastructure, no handler code in your application |

The first two categories are both client tools.